**How do I speed up the code-exploration phase of my Claude API agent, where it does lots of lookups that change nothing?**

Expose those lookups as dedicated tools such as `glob` and `grep`. Because they are read-only, they can be marked parallel-safe, and your harness (the code that handles Claude's tool calls) can then schedule several at the same time. The benefit depends on the searches being their own tools. When the same actions go through bash, the harness gets an opaque command string, can't distinguish a parallel-safe `grep` from a parallel-unsafe `git push`, and has to serialize. Parallelizing is one of the standard reasons to promote an action out of bash, alongside gating, rendering and auditing.